**A database that records only what the user typed**

Suppose an application saves each user's typed words but attaches an environment note only at send time. When history is rebuilt from the database, the note is missing, and Claude's earlier thinking now follows content that differs from the original. With preserved thinking, offered on Claude Sonnet 5.5 and other models in the Claude API, the fix is to store code-added context with the message it joined. Text that a user types mid tool loop likewise has a set place, the user message.